A marina's berth-booking kiosk has a hand-written stream reader. For every new piece of a Claude reply, it creates a blank record, ignores the opening event's payload, and waits for later events to fill the record in. Once in a while, a record stays blank.

That approach matches a `thinking` block, which starts with an empty `thinking` string and fills in through `thinking_delta` events and one `signature_delta`. It fails for a `redacted_thinking` block, which the Claude API can return when part of the reasoning is redacted for safety. This block has encrypted data and no text, and it arrives whole in its `content_block_start` event.

The reader has to save the block from that opening event and send it back like any thinking block. An estimated token count, a beta feature, can follow the block, so the reader must allow for later events without expecting a text field.